**Computing billed tokens per request in Python with compaction on**

*Q: We charge customers per token using the Anthropic Python SDK. With threshold compaction enabled on the Claude Messages API, which numbers give the real total for a request?*

Add up every entry in `usage.iterations`. Threshold compaction (beta header `compact-2026-01-12`) writes its summary in an additional sampling step, which is billed and counts toward rate limits. The top-level `usage.input_tokens` and `usage.output_tokens` sum only the non-compaction iterations, so they come up short whenever a new compaction ran.

```python
total_input = sum(i.input_tokens for i in response.usage.iterations)
total_output = sum(i.output_tokens for i in response.usage.iterations)
```

The array is present on every response while the compaction beta is enabled, so the same code handles requests in which nothing was compacted.